Sofia joined a project where her security-review helper keeps running on Haiku, although its file says `model: opus`. Asking Claude to start it on Opus changes nothing. Meanwhile, a fork of her conversation stays on the model she is chatting with.

The explanation is in a Claude Code settings file that sets `CLAUDE_CODE_SUBAGENT_MODEL` to `haiku` and `CLAUDE_CODE_SUBAGENT_MODEL_FORCE` to `1` (Claude Code v2.1.257 or later). As long as the force variable is on, Claude Code disregards the `model` field in subagent definitions, and Claude has no way to pass a model when starting a subagent.

Two kinds of work are exempt and keep their parent conversation's model: a fork, and a skill running in a subagent with `model: inherit`. For Sofia's `model: opus` line to count again, the force variable has to be off.